Anyone who had read that Claude Code's two system prompt file flags were limited to print mode had seen wording that was revised on March 5, 2026. With the 2.1.69 release, the docs were updated to state that interactive mode was supported. The flags covered by that clarification were `--system-prompt-file` and `--append-system-prompt-file`.